**`policyHelper.timeoutMs`**

`policyHelper.timeoutMs` is the Claude Code managed setting that limits how long Claude Code waits for the policy helper, the deployed executable that computes managed settings. Its value is an integer number of milliseconds, with a minimum of `1000` and a default of `10000`. Once the limit passes, the run counts as failed, exactly as if the helper had exited non-zero. At startup, that failure means Claude Code refuses to start. This example shortens the wait to five seconds:

```json
{
  "policyHelper": {
    "path": "/usr/local/bin/claude-policy",
    "timeoutMs": 5000
  }
}
```